**I clicked Add on the Plugins page in Claude Desktop to upload something, and it only lets me add skills. Bug? This is Claude for Government.**

It's a permission setting, not a bug. Administrators in Claude for Government control creating skills and adding your own plugins separately. When they permit skill creation but not user-added plugins, the upload and create options under **Add** on the Plugins page handle skills only.

With the other permission turned on, the same **Add** button would let you install a plugin from its `.zip` file or have Claude build one. Until then, you can still install plugins that your administrators have made available, by opening one under **Plugins** and clicking **Add**.